An organization that wants to keep Claude Code from picking up customizations out of user and project sources does it through managed settings, the settings it deploys itself. To shut out only MCP servers from those sources, the key is `strictPluginOnlyCustomization.mcp`. Hooks alone are blocked by `strictPluginOnlyCustomization.hooks`, skills alone by `strictPluginOnlyCustomization.skills`, and agents alone by `strictPluginOnlyCustomization.agents`. The parent key that spans all four types is `strictPluginOnlyCustomization`. None of these five keys works from a user, project or local settings file.